The product manager of a hiking-trail recommender wants to know whether the new "why this trail" panel rests on something experimental before it goes on the release plan. The developer is filling in the team's one-line fact card for each platform feature the app uses.

The panel uses streaming thinking summaries on Claude Platform: the request sets `display` to `"summarized"` inside `thinking`, and a summary of Claude's reasoning streams ahead of the answer. The feature's status is stable, and it is listed as stable on the Claude API, which the app calls with `claude-opus-5-6`.

The card can record one more attribute. Streaming thinking summaries is eligible for zero data retention, abbreviated ZDR. That eligibility has an exception, because restrictions apply to Covered Models. An accurate entry therefore reads "stable; ZDR eligible; restrictions apply to Covered Models" rather than a bare "ZDR eligible."